Higgsfield AI offers dedicated GPU capacity for teams whose content demands are growing. Its Claude Marketplace listing says this capacity gives a team room to produce more ads and creative variations across campaigns. The feature appears in the listing under the heading "Scale your production."